**Q: We were already serving skills over MCP with our own `skill://` layout before the Skills Extension came along. Are we compliant as is, or is this a redesign?**

Neither. According to SEP-2640, the MCP Skills Extension proposal (created 2026-04-23), existing implementations that use other `skill://` URI structures need to adjust in order to conform, and those changes are mechanical, not semantic.

The proposal named FastMCP's widely used SkillsProvider as an example. It diverged in three areas: URI structure, discovery (a per-skill `_manifest` versus a central index), and metadata mapping. Coordinating that migration was described as a near-term priority for the Skills Over MCP Working Group, which also cataloged existing implementations in a related-work survey.